Trimming history after compaction needs care on the Claude API when an async tool call, one answered at once with `status: "running"`, had not finished by the time of the compaction summary. Removing or changing that unfinished call is risky, and so is removing or changing the most recent result it had before that point. Either edit can make the conversation fail the prefix check of preserved thinking, whose outcome is model-dependent.